**Echo the assistant turn intact to reuse an MCP server's tools**

On the turn after an MCP connector server was added to a Claude Messages API conversation (beta), the client returns the previous assistant message with no edits and keeps both beta headers, `inline-tools-2026-09-15` and the chosen `mcp-client` header. A developer who would rather control the list directly can pin the server's tool list. Otherwise, with the message and headers preserved, the API skips asking the server and reads the tools from that message's `mcp_tool_listing` block.